**My manager thinks linking our cloud account is how you sign up for Anthropic's Cyber Verification Program. Is she right?**

No. A linked cloud account proves that your organization administers an AWS account, Google Cloud project, or Azure subscription. It grants no program by itself. Three other conditions matter:

- **Approval:** your organization needs to be approved for each program separately.
- **Access levels:** some programs have levels that you turn on for each account. The Cyber Verification Program has them for each linked AWS account or Google Cloud project.
- **Platform support:** a link can't make a program work on a platform that doesn't offer it. The Claude Help Center lists the platforms that offer the Cyber Verification Program.

Programs are requested in Anthropic's Verification Portal.